Priya, a data analyst on a Windows laptop, typed `claude` in PowerShell and was told it wasn't recognized. She couldn't remember whether she had finished installing Claude Code last week or only read about it. Before changing any settings, she needs to know whether the program exists on disk.

Claude Code's native installer places the program at `%USERPROFILE%\.local\bin\claude.exe` on Windows, and one PowerShell command tests for that file:

```powershell
Test-Path "$env:USERPROFILE\.local\bin\claude.exe"
```

`True` means the native install is there, so her next step is to check PATH, the list of directories the shell searches for programs. `False` means there is no native install. In that case she should install Claude Code, unless she already installed it another way, such as with npm or WinGet. If she did, she should check for conflicting installations instead.